**An empty POST with Bearer authentication for an enrollment URL**

No request body is sent when asking for an enrollment URL; the user profile's ID travels in the path. The call below sets `Content-Length: 0`, uses version `2026-10-21`, and authenticates with `Authorization: Bearer` followed by the API key:

```bash
curl https://api.anthropic.com/v1/user_profiles/$USER_PROFILE_ID/enrollment_url \
    -X POST \
    -H 'Content-Length: 0' \
    -H 'anthropic-version: 2026-10-21' \
    -H "Authorization: Bearer $ANTHROPIC_API_KEY"
```

This is the `api.anthropic.com` example for Create Enrollment URL in the beta User Profiles API. Even so, Claude API developers who want a Verification Portal link should create an action URL, because the enrollment URL is meant for Claude Platform on AWS.